At a logistics analytics vendor, a developer can't yet fetch Anthropic's list of customers who qualify for added safeguards. He has also sketched a job that would download the list again for every new signup.

The list is the eligibility list for Enterprise Frontier Safeguards (EFS) on Claude Platform. Access comes after two things: the vendor is approved, and it has accepted the EFS terms. He should confirm both first.

His job design should change too. Each version of the list is meant to be downloaded once, with its ID stored, and onboarding calls for the newest version. The download requests are the same ones used for zero data retention (ZDR), so any code the vendor already has for fetching the list for ZDR shows him what to send.